**What `actor: null` means**

`actor` set to `null` in a Safety Cases API (beta) message read means Anthropic recorded no sender for that flagged message. When the field has a value, it describes a single sender, never several. Even then it may not name the prompt's author: on Claude Platform, an `actor` of type `user_actor` identifies the account and not the person who wrote the prompt. Use your own logs of message IDs to find that person.